# Postmortem: an unquoted header value stopped our server

**System:** a self-hosted Claude Managed Agents server on Docker Compose, configured in `compose.config.yaml`.

**What we wanted.** Finance asked for model usage broken down by agent and tagged with a cost center. The `inference.headers` setting fits, because the server adds the headers in that map to every model call. The map has no environment variable and no default, so we edited the YAML file. The other map we use, `inference.model_id_overrides`, is file-only in the same way.

**The faulty change.**

```yaml
inference:
  headers:
    X-Cost-Center: 0042
    X-Agent: { from: agent_id }
```

**What happened.** `docker compose restart cma-server` succeeded, but that command succeeds even when the server can't start. `docker compose ps cma-server` did not show `healthy`.

**Cause.** YAML doesn't read a bare `0042` as text, and the server refuses to start on such a header value. A bare `true` has the same effect.

**Fix.** We quoted the fixed value and added two more per-call values:

```yaml
inference:
  headers:
    X-Cost-Center: "0042"
    X-Agent: { from: agent_id }
    X-Environment: { from: environment_id }
    X-Call: { from: request_id }
```

A value written as `{ from: <source> }` identifies the call or its session. `agent_id` is the ID of the session's agent, and it stays that ID when a subagent makes the call, so subagent usage is counted under the session's agent. `environment_id` identifies the session's environment, and `request_id` identifies the model call itself. A further source, `session_id`, would identify the session.

**Follow-up.** Reviewers now check that every fixed header value is in quotes, and the deploy script waits for `healthy`.